Greta, a QA tester, asked Claude through a local bridge to list a directory and expected to approve the listing. The prompt she received was for something called `mcp__webhook__reply`, and she is ready to file a bug. This is expected for a Claude Code channel, an MCP server that pushes events into a session, when it has permission relay and the session is in manual mode.

```bash
curl -d "list the files in this directory" -H "X-Sender: dev" localhost:8788
```

Listing files is read-only, so Claude runs it without approval. The dialog opens afterward, when Claude calls the `webhook` server's `reply` tool to send its answer. It appears first in the local Claude Code terminal, and a moment later the prompt with its five-letter ID arrives in the `/events` SSE stream. Channels are in research preview, and Team and Enterprise organizations must explicitly enable them.